**Now that the Skills API itself is stable, how would I opt in to a Skills feature that's still in beta from the SDK?**

Use the beta namespace, `client.beta.skills`, and give it the beta name. On Anthropic SDK releases that no longer send `skills-2025-10-02` automatically, that namespace accepts beta names for Skills features that are in beta. The way you supply them varies by language:

* `betas` is the default spelling, as in Python and TypeScript.
* C# and Go use `Betas`, on `client.Beta.Skills`.
* Java uses `.addBeta()` and Rust uses `.add_beta()`, with `client.beta().skills()`.

The releases that dropped the automatic header start at Python 1.2.0, TypeScript 0.122.0, Go 1.68.0, Java 2.59.0, PHP 0.45.0, Ruby 1.67.0, and C# 12.44.0. The Skills API as a whole needs no beta header.